A project manager at a private equity firm is drawing a timeline for a Claude trial and can't decide which tools the team should get first. Anthropic's Claude adoption roadmap for financial firms says that in most pilots Claude's product surfaces come online in a specific order.

Skills and plugins come first because they are low-risk and high-reuse. The Microsoft 365 add-ins come next; they extend what the pilot team has built into Excel, PowerPoint, Word and Outlook, where Anthropic says the bulk of front- and back-office work actually happens. Claude Cowork tends to come in at the back end of the pilot, when the team is ready to move from single-document work to project-level work that spans files and apps. Her timeline follows that sequence: skills and plugins at the start, add-ins in the middle, and Claude Cowork toward the end.